**Q: How does the Claude Security plugin spot protocol messages that get handled too soon?**

That job falls to step 4 of the early reachability audit, which is stage 2 of the attack-surface-analysis skill in the Claude Security plugin for Claude Code. For every message or input type, the audit compares two points. One is the earliest state at which the implementation actually processes the message. The other is the earliest state at which the required ordering permits processing it. Required ordering is recorded earlier in the audit from the protocol's specification or another source of intent, never from the dispatch guards being tested. Whenever the implementation processes a message earlier than the required ordering allows, the gap counts as a finding.